A wedding photographer's agent must pick several scattered images in a file manager by clicking while a modifier key is down. The developer wonders whether that takes a separate key-holding step around each click.

It doesn't in Claude's computer use toolset, `computer_toolset_20260801`. All five click members (`left_click`, `right_click`, `middle_click`, `double_click`, `triple_click`) accept the same two optional inputs. `coordinate: [x, y]` sets the target, and omitting it clicks at the current cursor position. `text` names modifier keys: `shift`, `ctrl`, `alt`, `super` (the Command or Windows key), or a `+`-joined combination such as `ctrl+shift`.

```json
{
  "type": "tool_use",
  "id": "toolu_01Qg8m3XqC5aRy7tD2eS4jUg",
  "name": "left_click",
  "toolset_name": "computer",
  "input": { "coordinate": [500, 300], "text": "ctrl" }
}
```

Unlike `hold_key`, which holds a key for a set duration, `text` holds the modifiers only for that click or scroll.